**Session model changes versus one-turn substitutions**

When a fallback model chain supplies a different model in Claude Code, it does so for one turn only, leaving the session's model untouched, so no post-switch hook fires. Real changes to the session's model do fire one. Those include a user's or client's request, an automatic model fallback, a plan mode entry or exit under a setting like `opusplan`, and Claude Code restoring the model on resume. The event that follows each of these four is PostModelSwitch, which needs Claude Code v2.1.251 or newer.